The Changes card on the session rail, to the right of the conversation, became the home of pull request controls in Claude Desktop Code sessions with v2.42304.0 (2026-10-15). Those controls had been in a bar above the message box. The menu for each open pull request has Auto-fix, Merge when ready, and auto-archive options. Third-party deployments did not get this change in that release.